**Showing only one team's budget asks**

Luis manages a four-person data team inside a large organization. His script downloads everyone's requests for a higher Claude spending cap and then throws away all rows that do not belong to his people.

The Claude API can do that filtering for him. List Spend Limit Increase Requests, `GET /v1/organizations/spend_limit_increase_requests` in the beta organization part of the API reference, takes an optional query parameter named `actor_ids[]`. It is an array of strings and filters by requester. Each value is a tagged user ID beginning with `user_`, so Luis collects his teammates' IDs to pass in. For one requester, the call is:

```
GET /v1/organizations/spend_limit_increase_requests?actor_ids[]=user_01WxYzAbCdEfGhJkMnPqRsTu
```

Because `actor_ids[]` is an array, it can hold all four IDs. Requests from a teammate who is no longer a member of the organization are excluded from the list.